To learn what investors are worried about after a quarterly report, Claude looks at the questions analysts put to management on the earnings call. The same pass through the call, whether heard or read as a transcript, records whether management sounded confident, cautious or defensive and which subjects it stressed, such as product launches, geographic trends or competition. It also records whether guidance was raised, lowered, maintained or introduced, along with anything surprising. These instructions form Step 4 of the workflow in the earnings-analysis skill, from the earnings-reviewer plugin in Anthropic's financial-services repository.